`toolset_name` appears on results from the Computer Use toolset on Claude Platform, the one identified as `computer_toolset_20260801`. It is one of four elements to learn when setting the toolset up. The other three are configs, member tools and batch actions. Developers arriving from `computer_20251124` can follow the documented migration steps to reach this toolset.